**Which browser use results must be images?**

Just two members of the Claude API's browser use tool, `browser_toolset_20260801`, require an `image` block in their result, and your application's browser automation produces both. When Claude needs a picture of what the viewport currently shows, the call is `screenshot`, whose only input is an optional `tab_id`. When a label or control is too tiny to make out, Claude names a rectangle by four viewport pixel values, `[x0, y0, x1, y1]`, and receives that area cropped and scaled up. That second call is `zoom`, with the rectangle in `region` and `tab_id` again optional.